**Q: I'm rolling out a tighter MCP policy next week. Claude Code will show people an error for servers they already had configured, so I can skip the announcement, right?**

Send the announcement. When policy blocks a previously configured MCP server at the time Claude Code starts, the server is just absent from `/mcp` and from the output of `claude mcp list`. It disappears silently, and the user gets no signal that policy caused it.

The policy errors you may have in mind appear in other situations, such as trying to add a blocked server with `claude mcp add`. For servers people already use, tell the affected users which ones are blocked when the new restriction goes out.